The quickest route to realistic test cases for a used-textbook marketplace's Claude-powered support bot appears to be last month's chat logs. The developer's plan is to export a few hundred conversations, save them in the repository, and sort out any concerns during code review.

That order is backwards. When the inputs for an eval (the example cases that a Claude application is run against and graded on) come from production traffic, two questions are mandatory. One is retention: whether and how long the data may be kept. The other is PII: what personally identifiable information it contains. Both get asked before any data is pulled, because raising them after the input file is committed is too late. The developer puts those questions to the eval's owner, gets the answers, and only then runs the export.